**Streaming partial messages and echoing user messages with the Claude Code SDK**

Developers building on the Claude Code SDK, which became the Claude Agent SDK on September 29, 2025, received several message-handling features that year. All SDK messages gained UUIDs on August 22, 2025 (Claude Code 1.0.86), and the same release could replay user messages back to stdout with `--replay-user-messages`. Streaming of partial messages followed on September 9, 2025 (1.0.109), through the CLI flag `--include-partial-messages`.